For a semester, a history lecturer has collected readings and grading instructions in three Claude chat projects. Now he wants that material in Claude Cowork and has begun re-attaching files by hand.

The "Import from project" option does this for him. He finds Projects in the left navigation panel, clicks "+" (or "New," if shown), and selects "Import from project." Clicking into the "Search projects in Chat…" field opens a drop-down of his recent projects, and the same field searches all of his projects. After selecting a chat project, he names the new Cowork project, chooses where to save it on his computer, and clicks "Create." The files and instructions from the existing Claude project transfer into a new Cowork project.

Bulk upload is not supported, so he imports his three projects one at a time.